To debug a customer's link status, an engineer on a logistics dispatch tool is about to add a token to the shared environment file that every service on the host loads.

That placement would have a side effect. The token is the operator service account's access token, obtained through Workload Identity Federation and used for status checks in the Claude Platform OAuth beta. The cURL call reads it from `ANTHROPIC_AUTH_TOKEN`:

```bash
curl "https://api.anthropic.com/v1/user_profiles/uprof_01HV9Z?oauth_app_id=clid_01ABcDeFgHiJkLmNoPqRsTuV" \
  -H "authorization: Bearer $ANTHROPIC_AUTH_TOKEN" \
  -H "anthropic-version: 2026-10-21" \
  -H "anthropic-beta: user-profiles-search-2026-08-30"
```

The Anthropic SDK and CLI also pick up that variable, and they would use it in place of federation. The engineer should set `ANTHROPIC_AUTH_TOKEN` only where cURL runs, such as the one terminal used for debugging, and keep it out of the services' environment.